**Running Claude Code where postinstall can't execute at all**

*In my environment npm postinstall scripts simply cannot run. Is there any way to launch the npm-installed Claude Code without that step?*

There is a wrapper for this case. Postinstall normally replaces the placeholder `claude` script with the native binary; the wrapper instead locates the downloaded platform package and launches it:

```bash
node node_modules/@anthropic-ai/claude-code/cli-wrapper.cjs
```

The price is one extra Node process every time Claude Code starts.

The wrapper depends on the platform package being present. If it prints `Could not find native binary package`, that package was never downloaded. Fix the disabled optional dependencies first: drop `--omit=optional` (npm), `--no-optional` (pnpm) or `--ignore-optional` (yarn), check `.npmrc` for `optional=false`, and reinstall.